`SandboxAskCallback` is the type of the optional second argument to `SandboxManager.initialize` in the Anthropic Sandbox Runtime. The callback receives `{ host, port }` and is asked about a destination that was decided by neither `network.deniedDomains`, nor `network.allowedDomains`, nor a per-command allow list. Under `network.strictAllowlist` it is never asked. If no callback is supplied, such a destination is denied.

```typescript
await SandboxManager.initialize(config, async ({ host, port }) => {
  if (await userApproves(host, port)) return true
  return false
})
```